Running `claude doctor` on his MacBook, a bioinformatics developer named Jonas sees a warning starting with `macOS Keychain is not writable`. Its fix does not say `Unlocking the Keychain won't help`, so unlocking is his next step toward letting Claude Code store credentials in the login Keychain again:

```bash
security unlock-keychain ~/Library/Keychains/login.keychain-db
```

Jonas enters his Keychain password when the command asks and then reruns `claude doctor`. A successful unlock means that the report no longer lists the Keychain warning.

If unlocking doesn't help, he resyncs the password. He opens Keychain Access, selects the `login` keychain, and chooses **Edit > Change Password for Keychain "login"** to bring it back in line with his account password. Another `claude doctor` run confirms whether the warning is gone.